**Order matters when auditing shell commands**

Logging only after a command returns misses the commands that never return. For an application running commands from Claude's bash tool (`bash_20250124`, Claude API), the audit trail should capture the command first and the output once it completes. In Python, with `session` as your long-lived bash process wrapper:

```python
logging.info("command=%r", command)
output = session.execute_command(command)
logging.info("output=%r", output[:200])  # first 200 characters
```

A hang or a broken session leaves the first record in place. Put this sequence in a single function that all commands pass through, such as `execute_and_log(session, command)`.